**Why does `/new-sdk-app` interview me one question at a time instead of sending a single list?**

That pacing is written into the command. `/new-sdk-app`, the agent-sdk-dev plugin's command for creating a Claude Agent SDK application, directs Claude to ask one requirement question, wait for your response, and only then ask the next. The stated reason is that this "makes it easier for the user to respond."

The order is fixed. Language comes first, with a choice of TypeScript or Python. The project name is second, the agent type is third, the starting point is fourth, and the tooling choice is fifth. Any question that you already answered through arguments gets skipped. Once all the questions are answered, Claude moves on to the setup plan.